Tomasz runs agent sandboxes on his team's own servers. His agent needs to look things up in MongoDB, and he would like it to query the database from its shell instead of having a handler relay each query.

The Claude Cookbook recipe "Fraud Review Agent with MongoDB Atlas and Claude Managed Agents" (published June 22, 2026) calls this arrangement Path B, in-sandbox pymongo. The MongoDB client, Python's `pymongo`, lives inside the sandbox that Tomasz hosts. He sets `MONGO_URI` as an ordinary container environment variable, and the agent queries MongoDB straight from its bash tool. The recipe includes a runnable image in `mongodb_on_cma/self_hosted_sandbox/`.

This path suits self-hosted sandboxes only. If Tomasz moved the agent to a cloud sandbox, the connection string would land in session history. There he should switch to a host-side custom tool (Path A), where his own backend runs the queries and holds the credential.